**I've worked with Cloudinary for years. Which tools in the Cloudinary Asset Management MCP Server for Claude act on a single asset?**

The tools for working with individual assets include these six, which the Claude marketplace listing for the Cloudinary Asset Management MCP Server names: `upload-asset`, `asset-rename`, `asset-update`, `get-asset-details`, `delete-asset` and `delete-derived-assets`. The naming pattern is not uniform, which matters when you type them exactly. Two of them put the noun first (`asset-rename` and `asset-update`), and the other four start with a verb. Deletion appears under two separate names: `delete-asset` and `delete-derived-assets` are distinct entries among the server's 23 listed tools.